A lawyer who says "where are we on [matter]" or "brief me on [matter]" is making the kind of request that one litigation-legal skill in Anthropic's claude-for-legal repository was written for. The skill needs to know which matter is meant, so it requires the matter's slug, its identifier. If none is given, or the one given is ambiguous, Claude is told to have the user choose from the active matters in a list. The command is `/matter-briefing [slug]`, which runs the `matter-briefing` skill.